**Our agent uses MCP servers and code execution alongside its own local tools. When a server call is left waiting, what's easy to forget in the follow-up?**

Two fields, each tied to a condition. In a mixed `tool_use` response, where the Claude API holds back a server tool until your client tools have run, check for these cases:

- **The response includes a `container`.** Send its ID back in the follow-up request.
- **The waiting block has the type `mcp_tool_use`.** Send the same `mcp_servers` as in the previous request.

These come on top of the usual parts: the unchanged assistant `content`, a user message with only `tool_result` blocks for the client calls, and the same `tools` array. If a request enables Resumable Messages (beta), follow that feature's steps for `tool_use` instead.